**Specialized prompts in a routing workflow**

In a routing workflow, where user input is categorized before Claude generates content, every category has a prompt of its own. Each prompt is written to capture the tone and approach that suit its category. It takes the form of a template with a placeholder, such as `[TOPIC]`, that stands for the user's input. A video script tool with Educational and Entertainment categories would therefore keep one prompt for educational scripts and a differently worded one for entertainment scripts.